# Runbook: a streaming agent with strict tools on a Claude message thread

**Scope.** This runbook covers an agent on the Claude API that streams responses, uses strict tools or a JSON output format, and sends `fallbacks` for server-side fallback. It runs on a message thread (beta, header `message-threads-2026-08-12`), where a create request stores the conversation and continue requests add new messages.

**Gate 1: how the stream ended.** A dropped stream on such a request is handled as output that doesn't match the schema. On models later than Claude 5.5, a mismatch can also end the stream with an `error` event once part of a strict tool call has been sent. Both cases go to procedure A.

**Gate 2: `stop_reason`.** On models later than Claude 5.5, the rare mismatched response can stop with `schema_enforcement_failed`; use procedure A. For `"refusal"`, follow refusal recovery. Finish this gate before looking at fallbacks.

**Gate 3: the author.** Read `usage.iterations` from the final `message_delta` event. With no `fallback_message` entry, continue the thread as usual. With one, a fallback model answered. The response is usable, but a thread keeps one model, so the turn was not stored and its `id` is a dead end. Rebuild with a create request, and pass that response through these gates too. Its `id` becomes the thread to continue once no `fallback_message` entry appears.

**Procedure A**

1. Execute none of the response's tool calls.
2. Stop continuing the thread, even if the API stored the response.
3. If you use the SDK thread helper, check its params. It drops refused turns unprompted but can keep a mismatched response, so remove a trailing `assistant` message of that kind from `messages`.
4. Send a create request without the response, ending with your last message.